**Q: I'm new to all this and I keep forgetting to describe my pictures for people who can't see them. Does the Automations.app Bluesky plugin have anything for that?**

It does. The Bluesky Posts Skills plugin by Automations.app includes a skill named `bluesky-accessible-media`. For organic Bluesky posts, the skill creates three things: human-readable media descriptions, alt text and visual-copy QA. Alt text is the written alternative to an image that you are asking about, and QA stands for quality assurance, here applied to visual copy. Because the plugin is instruction-only, with no live Bluesky integration or posting, `bluesky-accessible-media` produces the text but does not publish it.